**Q: My manager is nervous that adding the `thinking-binding-controls-2026-08-01` beta header in production will alter Claude's answers. Will it?**

Not on its own. Sent without the `thinking.block_binding` field, the header does not turn enforcement on and does not change what the model receives. What it adds is visibility into the Claude API's preserved-thinking check, which tests whether the conversation before each replayed `thinking` block was edited. On a request that gets no error, the API records the check and lists each failing block in the response's `input_transformations` array as a `thinking_mismatch_allowed` entry.

That makes header-only requests the zero-risk way to find history edits in production traffic. They won't show what enforcement costs; for that, set `prefix_mismatch_behavior` under `block_binding` on a test slice.